CMYK JPEGs and some animated WebP files trigger their own versions of Claude Code's `Unable to resize image` error. Claude Code cannot decode a CMYK JPEG, so one that is over the pixel limit (for example 2000x2000px) cannot be sent; re-save it as an RGB PNG or JPEG and try again. An animated WebP fails the same way when it is over the limit and Claude Code cannot decode its first frame. For that file, save the first frame as a PNG or JPEG and attach the result.